A choir director rehearsing online gets a note from one alto and can't tell whether the whole group saw it or only she did. All messages look alike, so she asks the app's designer to mark the one-to-one notes.

In the Zoom Video SDK for Web, private chat messages are identified by the `isPrivate` flag, a boolean in the message payload delivered with the `chat-on-message` event. The React `Chat` example in the partner-built Zoom plugin (anthropics/knowledge-work-plugins repository) reads the flag twice while rendering a message. It adds a `private` CSS class to the message's container, and it shows a "(private)" badge after the sender's name.

```typescript
<div key={msg.id} className={`message ${msg.isPrivate ? 'private' : ''}`}>
  <span className="sender">{msg.sender.name}</span>
  {msg.isPrivate && <span className="private-badge">(private)</span>}
  <p className="text">{msg.message}</p>
</div>
```

The designer can style the `private` class so these messages look different from public ones.